Connectors on a computer login that several people share changed in Claude Desktop v2.26454.0 (2026-10-06) for third-party deployments. Each person now kept their own sign-ins for built-in and OAuth connectors. When a different person signed in, they started with their connectors disconnected. The earlier person's sign-ins were kept for when that person signed in again.